Resistance to prompt injection through tool results has a side effect on Claude Sonnet 5.5 and Claude Haiku 5.5. When a `role: "system"` message directly follows a tool result in the Claude Messages API, these models might treat it as untrusted and skip it, even if it carries a real request from the user. The request should ride inside the `user` message that delivers the results, positioned after the final `tool_result`, as a `text` block:

```json
{ "type": "text", "text": "Also update the changelog before you finish." }
```